Dashboards that cover both security auditing and spend analytics for Claude Enterprise are part of what the Splunk integration supplies. Audit records, usage figures, costs, and spend limits are pulled in through the Claude Compliance API together with related Claude APIs. The events arrive CIM-normalized, detections come ready-made, and the dashboards also address governance and usage. A Claude Enterprise team that wants cost and spend-limit data next to its audit data can follow the setup guide for Splunk, a Cisco Company.